**Does my session get killed when it runs out of budget?**

*I'm new to Claude Managed Agents and want to put a spending cap on a long job. I'm nervous that hitting the cap destroys the session and I lose everything. What actually happens?*

The session pauses and is not terminated. When you create a session with a budget, the platform runs a check ahead of every model request: has the consumed list cost, meaning the spend tracked for the session so far, reached the cap? If it has, the thread is paused. The session then goes idle and reports `stop_reason: budget_reached`.

Because the session still exists, the work can continue. Updating the budget to a value above the consumed list cost, or removing the budget, resumes the paused work automatically.